**Q: Can someone walk me through what a job spanning several Office apps looks like with Claude?**

Anthropic describes a workflow in Claude for Microsoft 365, its product that puts Claude inside Excel, PowerPoint, Word, and Outlook, under the heading "Turn an email into a deliverable." It has five steps:

1. Triage email.
2. Open the brief in Word.
3. Build the model in Excel.
4. Make the PowerPoint deck.
5. Draft the review invite.

Context carries across each step. When the brief is opened from the inbox, for instance, the context comes with it into Word. The review invite at the end opens in Outlook's native compose form and waits for the user to click send.